Nadia, a data analyst on a Max plan, starts Claude Code in her terminal one morning and sees a message that she didn't trigger:

```text
Your default is now Sonnet 5.6, as 4.6 left the model list
```

She had saved Sonnet 4.6 as the model in her user settings. Anthropic removed Sonnet 4.6 from the model list for Pro, Max, and Ultra plans on December 17, 2026. On those plans, Claude Code might change a Sonnet 4.6 model saved in user settings to `sonnet`, the alias that selects Sonnet without a version number. After that change, a notice like this one appears the next time Claude Code starts in the terminal.

If Sonnet 5.6 suits her, she leaves the setting alone and uses Claude Code v2.1.354 or later. To keep using Sonnet 4.6, she starts a session with `claude --model claude-sonnet-4-6`.